Claude.ai and the Claude iOS app launched in Europe in May 2024. Anthropic brought the same two products to Canada the next month, in June 2024. The sequence of these regional launches was therefore Europe first and Canada second, and each of the two launches covered both Claude.ai and the app for iOS.